A crossword-clue generator works at its lower reasoning settings, yet requests at the deepest ones come back with HTTP 400. The developer is puzzled, because she copied those values from the model's list of supported levels.

That list is only half of the rule. On the Claude API, the effort levels a request may use in `output_config.effort` depend on the model and also on the `thinking` setting sent with it. Some `thinking` settings reject the top effort levels with a 400 error, even when the model supports those levels otherwise. She should look at what her code sends for `thinking`, read everything documented for that model's thinking and effort behavior, and test only the levels valid for that pairing. Editing `thinking` to get past the error needs its own check first, since some current models return a 400 for a disabled or budgeted `thinking` configuration.